**A WebSocket prompt that `bypassPermissions` mode can't skip**

Some Monitor WebSocket watches in Claude Code need approval even in `bypassPermissions` mode, and neither the auto mode classifier, a `PreToolUse` hook, nor an allow rule can grant it. You answer the prompt yourself or approve it from a `PermissionRequest` hook. If no one is able to respond, as in `dontAsk` mode, the watch is denied. In v2.1.319 or later, this behavior comes from an ask rule written `Bash` or `Bash(*)`.